**One-at-a-time removal of kept changes**

One-at-a-time removal is how a measured latency search, which compares many speed changes to a Claude API workload on an eval, sizes the parts of its two chosen results. A kept change is one that did its job when measured. Each is switched off once, caching among them, in the same passes that run the result. Sweep settings get the same treatment: if the result uses a different model, effort, thinking or fast mode setting from the baseline (the current setup), that setting counts as a kept change and is removed by restoring the baseline's value.